Seconds after startup, a sports league's developer searches the log for proof that the fixtures and referee-roster servers are linked to Claude, and the screen stays blank. That alone isn't a fault in a Claude Enterprise MCP tunnel. On Docker Compose, the connection check is:

```bash
docker compose logs tunnel-client | grep -E "relay authenticated|at capacity"
```

With no log lines in the first seconds, the right response is to run the search again. What comes next depends on the output. If `relay authenticated`, the sign that Anthropic accepted the connect token, still isn't there, the troubleshooting case is a tunnel client that never connects. If the lines do appear but name only the fixtures route, the developer adds the missing referee-roster route. The same cases hold for Helm installs, and for research preview tunnels only on release 3.0.0 or later.